Anyone can describe an idea in natural language and have Claude go and implement it: Niklas Gustavsson named this as something that Claude and similar tools had unlocked. He connected it to a large investment in prototyping, one that targeted the non-engineering cohort as well as engineers. The company making that investment was Spotify, where Gustavsson is Chief Architect and VP of Engineering, and he described it to Boris Cherny, the creator of Claude Code, in the Office Hours interview series.